**Q: Scientific Problem Selection skill: Claude Code only, or can I get it without a terminal?**

You can get it without a terminal. The Scientific Problem Selection skill is available in both Claude.ai and Claude Code, and the setup differs between them. In Claude.ai, you download the scientific-problem-selection skill as a ZIP file and upload it. Individual users upload it to their own skills, and Organization Owners on Team and Enterprise plans can upload it for their organization. Code execution needs to be turned on in Claude.ai. In Claude Code, two plugin commands install the skill:

```
/plugin marketplace add anthropics/life-sciences
/plugin install scientific-problem-selection@life-sciences
```